Priya runs a support chatbot, and some replies take far longer and cost far more than others. Her logs record only when each Claude request started and finished, so she cannot tell where the time and tokens went.

OpenTelemetry (OTel) tracing answers that question for Claude requests. It records spans, which are timed steps with attributes, and they come from two places. The Claude SDK emits spans inside Priya's own process, one per request it sends. The Claude API emits spans on Anthropic's side for the work done inside each request, and delivers them straight to her observability backend. The API's spans are available on the Claude API only.

As of the Claude Cookbook notebook published on October 13, 2026, both halves were in beta. Span names and attributes can change between versions, so any dashboards or alerts that Priya builds on them may need updating when versions change.